A direct message (DM) with Claude in Claude Tag can reach information in public channels through search. Name a public channel in the workspace and Claude searches it for you. This lets you catch up on what happened in that channel without posting anything there. The search applies to public channels, and you point Claude at one by giving its name.